**Live ERP connector plus an ERP export of the same data: which wins in Claude for Manufacturing?**

When they don't line up, the user decides. With both the live ERP and an ERP export in hand, the plugin's `data-consolidate` skill checks how much their keys overlap before joining them. If the overlap is zero or low, it asks which of the two is authoritative. That answer is stored in the ERP scope part of the plant context, separately for each entity, so the question comes up only once. A recorded entry looks like this:

```markdown
- **Source of truth:** items, sales orders - NetSuite connector; work orders -
  MES export
```